**How do I sanity-check that Claude analytics numbers actually belong to the app I'm auditing?**

Start from the assumption that they might not. Unfiltered Usage and Cost Analytics figures describe the entire organization, Claude Code and Console use included.

Compare the report with the application's code on two points: whether the same models appear, and whether the volume is a believable order of magnitude. A failure on either one signals a mismatch. Reconcile the report against an estimate made from the code, then narrow the reads on both `/usage` and `/cost`. Use `products[]` to restrict by product, checking its total against an unfiltered one because it drops unattributed rows. Use `api_key_ids[]` or `workspace_ids[]` where the application has its own key or workspace.